A product team used to have Claude read its OneNote meeting notes. The day after an Owner restricted a single document tag, those notes stopped opening, though nobody had tagged the notebook.

The cause is sensitivity label blocking, in beta for Claude Enterprise plans, which keeps Claude from content with chosen Microsoft Purview sensitivity labels. The Microsoft 365 connector checks labels on Word, Excel, and PowerPoint files, PDFs, and MP4 videos. OneNote, Loop, and Whiteboard items are handled differently: while the blocklist has at least one label, the connector refuses them regardless of their label.

Changing a label on the notebook won't help, then. Before adding a first label, an Owner should tell teams that rely on OneNote, Loop, or Whiteboard to expect these refusals. Other file types, such as text files and images, aren't checked.